A small agency builds event-ticketing back ends for clients, and its prototype has an agent divide a large venue-data cleanup among many helper agents. The prototype calls the Claude API directly. The next client works on Google Cloud and another works on AWS, so the lead developer is sketching a fallback job runner in case the feature is missing there.

He can skip the fallback as far as platform support goes. The prototype uses dynamic workflows in Claude Managed Agents, which let an agent write a program that runs many agents and combines their results. The feature is supported on three platforms: the Claude API, Claude Platform on AWS, and Claude Models on Google Cloud (Anthropic managed). Its status is beta on each of them, so neither client gets a more finished release by picking one platform over another. The required beta header is `managed-agents-2026-04-01`.